Checking that Claude Code can actually reach Asana involves three actions. First, approve the Asana consent that opens in the browser the first time the V2 MCP server is used. Second, type `/mcp` and look for `asana` with the status connected. Third, try a real request; the suggested one is "list my Asana workspaces". These actions close out the setup printed by `/asana-setup`, the command in the Asana plugin of anthropics/claude-plugins-official.